**Reading the prompt behind Claude Opus 5.6 on claude.ai**

Anyone who wants to see which system prompt Claude Opus 5.6 runs with on claude.ai or in the Claude apps can read the text, because Anthropic makes it public. A developer comparing their own prompts with Anthropic's might start there. The place to look is the Claude Platform release notes, where a system prompts section holds an entry for Claude Opus 5.6.